**I figured that if `messages.create` returns without an exception, my ticket classifier can go straight to parsing the tags. Am I missing a check?**

Yes. Claude can decline a request, and the returned message then has a `stop_reason` of `"refusal"`. A declined response has no complete text to parse, so Anthropic's Python ticket routing example, which calls Claude Haiku 5.5, tests for it before touching the content:

```python
if message.stop_reason == "refusal":
    raise RuntimeError("Claude declined to classify this ticket.")
```

Put the check directly after the API call and ahead of the code that looks for the `<summary>` and `<intent>` tags. The deployed function then stops with an error when a ticket is declined. The evaluation version of the example differs: it records a refusal as a wrong classification and keeps going.